While choosing a model for a network defense training simulator, an engineer shortlists Claude Mythos 5.1 based on its listed price and asks a manager how the company can start using it.

Claude Mythos 5.2, Claude Mythos 5.1 and Claude Mythos 5 have limited availability. They are open only to organizations verified through Anthropic's verification programs, one of which is the Cyber Verification Program. A published price, such as $10 input and $50 output per million tokens for Claude Mythos 5.1, doesn't mean that every organization can call the model.

To request access, the company applies to the program that covers its use case, with details at https://support.claude.com/articles/14604842. For budgeting in the meantime, Claude Fable 5.1 is listed at the same token prices as Claude Mythos 5.1 and isn't marked as limited availability.